**Q: Effort param: beta or production-ready? Works on Microsoft Foundry and Bedrock too?**

Claude's effort parameter, which sets how many tokens the model spends on a response, is a stable feature, not a beta. It has stable status on each of these platforms:

- Claude API
- Amazon Bedrock, including bedrock-runtime
- Claude Platform on AWS
- Claude Models on Google Cloud, both Anthropic managed and Google managed
- Microsoft Foundry

The feature is also eligible for zero data retention (ZDR), with restrictions that apply to Covered Models. Platform support is only half of the check: the model you call must support effort as well.